**I'm an Owner in our Claude organization but only a regular member on GitHub. Can I finish linking GitHub for Claude Tag myself?**

Not with those roles. The person who completes the link must be both an owner of the GitHub organization and an Owner in your Claude organization, so one of the two isn't enough. You can hand the job off with a prepared request. Go to **Organization settings > Git providers** (`claude.ai/admin-settings/source-control`) and, in the **GitHub** section, click the **Not the GitHub owner? Send instructions** link. In the dialog that opens, click **Copy message**, then send the copied request to someone who is an owner of the GitHub organization.